Before signing off a release, Hannah, a release manager, wants to note which exact version of each skill counts as the newest right now. She also asks whether her script must handle a skill that has no version at all.

Both answers are in `latest_version_id`, a read-only String on each entry of `items` in the `anthropic_skills` data source, part of the public beta Anthropic Terraform provider. It holds the ID of the newest Skill Version, and that version is what `latest` references resolve to. Hannah needs no branch for a missing value: a Skill holds at least one version, so `latest_version_id` is always set.

```hcl
data "anthropic_skills" "all" {}

output "newest_versions" {
  value = { for s in data.anthropic_skills.all.items : s.id => s.latest_version_id }
}
```

The output pairs each skill's unique `id` with the version that `latest` currently means.